**Q: The application page says Approved, yet our engineers see no sign of Enterprise Frontier Safeguards running. Did something break?**

Probably nothing broke, because approval alone doesn't turn it on. For Enterprise Frontier Safeguards (EFS), which is in beta, approval makes your company eligible and goes no further. Two steps remain before EFS is on: your company accepts the terms, and it sets up a workspace. This holds on Claude Platform, Claude Platform on AWS and Claude Models on Google Cloud (Anthropic managed). On Claude Platform, you begin in the Verification Portal, Anthropic's site for applying to programs, with the setup button that it shows, such as **Finish setup**. Plan before you click, since you can't undo accepting the terms there yourself.